Two URLs, `https://auth.example.com/.well-known/oauth-authorization-server` first and `https://auth.example.com/.well-known/openid-configuration` second, make up one case of Claude.ai's authorization server metadata discovery for Model Context Protocol (MCP) servers. They apply when the server implements Protected Resource Metadata (PRM) and PRM points to an authorization server such as the example `https://auth.example.com/`. Anthropic's draft deprecation announcement in anthropics/claude-ai-mcp heads this case "With PRM returning an auth server at the root".